The server that publishes signing keys at Hana's company uses a certificate from the company's own certificate authority (CA). As the network administrator, she wants to check whether the issuer registered with their Anthropic organization has that authority's certificate on record.

The `anthropic_federation_issuer` data source of the Anthropic Terraform provider (public beta) shows this in `ca_cert_pem`. The attribute is an optional custom CA, in PEM format, for TLS verification of the JWKS fetch, which is the request that retrieves the issuer's JSON Web Key Set.

Two of the three nested `jwks` blocks have it: `jwks.discovery` and `jwks.explicit_url`. The third block, `jwks.inline`, has only `keys` and no `ca_cert_pem`. Hana should look under whichever block describes how her issuer's keys are obtained. The value is a read-only String in the data source.